**The `ConfigChange` hook event**

`ConfigChange` is a hook event in Claude Code, Anthropic's agentic coding tool, and it was added in version 2.1.49. It fires when configuration files change during a session. According to the Claude Code changelog, the event enables enterprise security auditing and optional blocking of settings changes.